**Two teams here run MCP tunnels on Claude Platform with Anthropic's Helm chart. One never touches its server certificate, while the other re-signs it by hand. Which team set things up wrong?**

Neither team did, because renewal follows the provisioning mode. With programmatic access, where the chart's setup component authenticates through Workload Identity Federation, the chart deploys a CronJob that renews the server certificate automatically. An install without programmatic access (`setup.enabled: false`) has no such CronJob, so someone must sign a new certificate manually.

The first team still has a duty. The chart supplies the automation, but watching the expiry date and confirming that a renewal really completed remain your responsibility in both modes. MCP tunnels on Claude Platform are in research preview.